**Q: My campaign is big. I figured I'd let canva-creator start with three design options per post and drop to one halfway through if it drags. That works?**

No, the number is locked for the entire session once chosen. The canva-creator skill in Anthropic's small-business plugin lets you set 1, 2 or 3 candidate designs per Canva-bound calendar row, but you make that choice before Stage 1, the posting calendar, starts. The default is 3, and saying "single candidate" selects 1. If the projected total exceeds 30 Canva designs, the skill tells Claude to recommend single-candidate mode upfront, on the grounds that large campaigns run out of headroom fast.